**`skillOverrides` keys on bundled skill aliases**

`skillOverrides` is the Claude Code setting that hides or collapses skills, normally keyed by each skill's own name. In managed settings and in files passed with the `--settings` flag, a key on a bundled skill's alias also applies to the skill. For instance, `checkup` is an alias for `/doctor`, so the entry below affects `/doctor` when it is placed in either of those two locations.

```json
{
  "skillOverrides": {
    "checkup": "off"
  }
}
```